# Code Review: A Report on Claude Code Managed Settings

A teammate wrote a shell and Python report for a Claude Enterprise organization. It uses the Claude Code Managed Settings API, a beta on the Claude API that only Claude Enterprise organizations can call. The fetch step needed no changes, given that `ANTHROPIC_API_KEY` holds an organization-level Admin API key scoped to `read:claude_code_managed_settings`:

```bash
curl https://api.anthropic.com/v1/organizations/claude_code/managed_settings/configuration \
    -H 'anthropic-version: 2026-10-21' \
    -H 'anthropic-beta: ce-claude-code-managed-settings-2026-10-06' \
    -H "Authorization: Bearer $ANTHROPIC_API_KEY" > config.json
```

The Python parsing step drew three comments:

```python
import json

config = json.load(open("config.json"))
grouped = config["mode"] == "rbac_groups"
changed_on = config["mode_updated_at"][:10]
version = int(config["rbac_group_order_version"])
```

**`grouped` is always false.** `mode` is an object with a `type` of `organization` or `rbac_groups`. The comparison has to read `config["mode"]["type"]`.

**`changed_on` can crash.** `mode_updated_at` is an RFC 3339 timestamp of the most recent mode change, but it is `null` for an organization whose mode has never changed. Slicing `None` raises an error.

**`version` should stay a string.** `rbac_group_order_version` is an opaque version of `rbac_group_order`, the precedence list of RBAC Group IDs. It changes each time that order changes, and it is sent back along with a new order. Keep it exactly as received.

The revised lines:

```python
grouped = config["mode"]["type"] == "rbac_groups"
updated = config["mode_updated_at"]
changed_on = updated[:10] if updated is not None else "never changed"
version = config["rbac_group_order_version"]
```